**Stopping polled or pushed MCP events**

To cut off pushed events over stdio, an MCP client sends `notifications/cancelled`. Over HTTP it gets the same result by aborting the request stream. Polled events need less: they cease once the client stops polling. In each case the action is taken on the client side. Together these steps form the kill switch for poll and push delivery in the Model Context Protocol's Events extension, SEP-3415, which was created on 2026-10-05.